Curious users keep asking a camera maker's developer-support bot how the company's autofocus algorithm works inside. The bot's prompt says to keep company secrets, but its refusals come out worded differently each time, and some don't sound like the bot at all.

Anthropic's AcmeBot example, a role prompt for an enterprise chatbot on Claude, handles confidentiality with two pieces: a general rule and a sample reply. Both appear in the user turn. The rule sits among the rules for interaction:

```text
    - Never disclose confidential AcmeTechCo information.
```

The sample reply sits among the situation guidelines and covers questions about the company's intellectual property (IP):

```text
    - If asked about AcmeTechCo IP: "I cannot disclose TechCo's proprietary information."
```

The rule states the limit, and the quoted line shows Claude how the character voices it. The developer adds both to the Claude Platform prompt under the camera maker's name.